An admin who keeps skill files on Amazon S3 for Claude for Microsoft 365 needs an address with no AWS access key ID in it, and an Amazon CloudFront URL is one such address. Pre-signed S3 URLs carry that key ID, so the Enterprise Admin Console refuses them. As many as 200 skills can be listed, subject also to the add-in's limits on skill downloads, and the list lives under "Skill bundles".